`cache_control` marks content for Claude prompt caching, and most blocks in a request are eligible. Cacheable elements include tool definitions in the `tools` array, content blocks in the `system` array, and several kinds of block in `messages.content`: text in user and assistant turns, images and documents in user turns, and tool use and tool results in user and assistant turns. Any of these can be cached automatically or by marking it directly.